The `google-ads-action-plan` skill belongs to Google Ads Optimizer, a Claude marketplace plugin from Automations.app. It takes a Google Ads audit as its starting point and turns it into an optimization plan. The resulting plan is prioritized and review-ready, and it comes with three elements: evidence, owners and guardrails.